A car-wash chain's agent on Claude Fable 5 tidies membership records for an hour, and managers only want to know roughly how it went. The developer wonders whether to build a channel for mid-task messages anyway.

For now it is probably unnecessary. When an agent merely narrates routine progress, the model's own summaries are typically adequate. The answer changes once the interface depends on verbatim content or direct interaction mid-task, for example if managers must read a drafted customer email or get a question answered while the job runs. Then the developer adds `send_to_user`, a client-side tool whose input the app displays as written, and pairs it with system prompt language, since Claude Fable 5 rarely calls it unprompted:

```text
Between tool calls, when you have content the user must read verbatim (a partial deliverable, a direct answer to their question), call the send_to_user tool with that content. Use send_to_user only for user-facing content, not for narration or reasoning.
```